A company that has built its own mods for Claude Code, meaning plugins with a JavaScript or TypeScript hooks module, may want them installed across the whole organization instead of for one team or a handful of people. That job falls to an administrator, who can install the organization's mods through managed settings.